**We've had Access Transparency since before the transparency log launched, and we un-enrolled for a while too. Which events should lack `transparency_log_leaf_index`?**

Both parts of your history match the only two cases in which the Compliance API Activity Feed omits that field, which gives an event's position in the transparency log (beta):

1. Your organization was not enrolled in Access Transparency, either before enrollment or between an un-enrollment and a re-enrollment.
2. The event was recorded before your organization's log was created. For an organization enrolled before the transparency log was introduced, this includes its earlier history.

An `anthropic_access` or `cmek_preserve` event without an index is not expected if it is dated after log creation and falls inside an enrolled period.